**Which connector supplies a metric, and in what order the calls go out**

When a small-business report needs figures from several connected tools, Claude is meant to request all of them together in a single parallel batch instead of querying one tool after another. That instruction, along with a mapping that says which connector each report metric comes from, is found in `reference/data_sources.md`. The file belongs to the report-builder skill of the small-business plugin that Anthropic publishes in its anthropics/knowledge-work-plugins repository.